A plant manager at a drinks producer has just finished expanding her site and notices that her technicians still spend much of their time on breakdowns. She looks for a comparable company that faced the same pattern.

William Grant & Sons is one. Its distilleries produce Grant's whisky and Hendrick's gin, and it had just completed a major expansion at its facility on Scotland's west coast when it saw an opportunity to improve efficiency. According to Anthropic's customer story on IFS Nexus Black, fragmented data meant that technicians had to react to problems instead of preventing them. At that point 38% of repairs were reactive, which led to costly downtime. The company adopted Resolve, IFS Nexus Black's AI assistant built on Claude, and the distillery can now predict failures before they happen. The 38% figure describes the period before Resolve.